While reviewing a teammate's code at an online tutoring company, Mei notices that the reply to removing someone from their Anthropic organization seems to identify the person twice. The code reads one of the two fields, and she wonders whether it picked the right one.

In Anthropic's organization Users API, the `UserRemoveResponse` object has two string fields that hold the ID of the User:

```
user_id: string
id: string    (deprecated)
```

The `id` field is deprecated, and Anthropic's API reference says: "Use `user_id` instead; `id` always has the same value." Because the two values always match, switching fields does not change which ID the code receives. Mei's teammate had read `id`, so her review comment asks for that line to read `user_id`, the field that is not deprecated.